Does Microsoft take over running Claude when a Foundry deployment sits on Azure hardware? It does not. With Claude in Microsoft Foundry, Anthropic operates the inference service whichever infrastructure is underneath. What the developer controls, at the moment of configuring the deployment, is that infrastructure. Selecting Azure infrastructure means the option named Hosted on Azure, and selecting Anthropic's own infrastructure means the option named Hosted on Anthropic.